Google Ads has no native connector in the ad-manager skill of Anthropic's Small Business plugin. The skill reaches it through a Zapier connection built with `build-connector`, and Claude offers that connection once, when the owner runs ads on Google. The data available is whatever the connected Zapier actions expose. If no connection exists, a CSV export from Google Ads still works.